**Evaluating a newly released product in Claude Enterprise**

Deciding how to handle a newly released Claude product comes down to settling access, identifying what the product brings with it, and judging whether risk changes. In a Claude Enterprise deployment these are phrased as "Who gets it?", "What does it carry?" and "Does it move risk?", and they are repeated per product. A further question can become necessary when the product is of a new kind and operates where current controls have no view. Agent surfaces are the precedent: their arrival brought task-scoping into spend guidance.